Three details matter when setting up the knowledge-wiki quickstart from `anthropics/claude-quickstarts`: the SDK version, the SEC user-agent and the fetch order. For that reason, an improvised setup is ruled out when a user asks Claude for a walkthrough. Claude should instead open `skill.md` in `managed-agents/knowledge-wiki` and go through its steps in order. This instruction comes from the quickstart's `CLAUDE.md`.